Kwame's Claude Code mod alerts Claude when a deploy fails, but alerts vanish whenever he has just pressed Esc. The fix is a JavaScript wrapper that his background job calls instead of `$.prompt.submit`. It saves refused or dropped text, and a `turn.complete` hook resubmits it.

```javascript
// Above register
let pendingText = null

async function submitPrompt($, text) {
  let reason
  try {
    const result = await $.prompt.submit({ text })
    reason = result?.drop ?? ''
  } catch (error) {
    reason = String(error?.message ?? error)
  }
  if (reason.includes('the session was stopped and nobody has sent input since') ||
      reason.includes('was removed from the queue before it ran')) {
    pendingText = text
  }
}

// Inside register
on('turn.complete', async ($, e, next) => {
  if (pendingText !== null) {
    const text = pendingText
    pendingText = null
    submitPrompt($, text)
  }
  return next(e)
})
```

The hook clears `pendingText` before retrying so that a second run doesn't send the same text. It omits `await` because the hook would otherwise stay open until the new turn starts. If the retry is refused too, the wrapper stores the text again for a later `turn.complete`. Other results and errors aren't retried.